Every Monday, a podcast producer pastes a hand-written recap of past episodes into the system prompt so Claude knows which guests and topics have already aired. The recap grows longer each week.

The memory tool on the Claude API replaces that ritual. Claude stores notes as files under `/memories` and reads them back in later conversations, while the producer's application keeps the actual data. It is available on all Claude 4 and later models, and adopting it takes two steps.

First, add one entry to the request's `tools` array:

```json
{"type": "memory_20250818", "name": "memory"}
```

Second, write a client-side handler for each memory command, since Claude only requests file operations and the application carries them out. That handler must refuse any path outside `/memories`. This safeguard is called path traversal protection, and it should be understood before the handler code is written.